**`allowManagedPermissionRulesOnly` and skills in Claude Code**

`allowManagedPermissionRulesOnly` is a setting that an organization places in managed settings. With it set, Claude Code ignores the `allowed-tools` field, which normally pre-approves tools, in project skills, personal skills and certain other sources. For project and personal skills, this behavior requires Claude Code v2.1.282 or later. The tools that an affected skill lists go through the organization's managed rules and the normal permission prompt instead.